Claude Tag, the beta product that brings Claude into Slack as a teammate, does not read all of Slack. According to Anthropic's September 14, 2026 article on healthcare organizations, it sees only what a workspace member sees. It can read the workspace's public channels and search them by keyword, but it has no access to private channels that it hasn't been invited to.